A one-line `helm uninstall` sits in the cleanup script of a meal-kit company, aimed at the early link between Claude and its supplier portal. For a Helm install of a Claude Enterprise MCP tunnel marked "This is a beta tunnel", removal takes more than that line. After the old connectors are removed, run:

```bash
kubectl -n mcp-tunnel scale deployment/mcp-tunnel --replicas=0
kubectl -n mcp-tunnel wait --for=delete pod --timeout=330s \
  -l app.kubernetes.io/instance=mcp-tunnel,app.kubernetes.io/component=gateway &&
  helm uninstall mcp-tunnel -n mcp-tunnel
```

The first command scales the deployment to zero. The second waits up to 330 seconds for the gateway pods to be deleted, and `&&` lets the uninstall run only if that wait succeeds. Repeat this for each install of the old tunnel with that install's own name (`mcp-tunnel` by default). A command naming `mcp-tunnel-3` acts on the replacement.